# Questions from a team moving Claude Code onto the Claude apps gateway

The Claude apps gateway is a self-hosted service placed between Claude Code clients and a model provider, with sign-in through the organization's identity provider (IdP). These questions concern existing setups and apply to sessions signed in with `/login`.

**Some developers have claude.ai logins or Anthropic profiles. Which credential do their requests use?**
The gateway token. After a gateway sign-in, Claude Code authenticates model requests with that token in place of Anthropic profiles or a previous claude.ai login.

**We already receive Claude Code telemetry at our own collector. Can that continue?**
Yes, with one of two changes. List the collector as a `forward_to` destination so the gateway relays exports to it, or name the collector in a policy so exports bypass the relay.

**How soon does a disabled employee lose access?**
It depends on the IdP and on the `ttl_hours` setting. When the IdP turns down that user's next refresh, the session runs out within `ttl_hours`.

**Does `/logout` tell the server to end the session?**
Only under specific conditions. The gateway's discovery document has to advertise a `revocation_endpoint`, and that endpoint must be on the same scheme, host and port as the gateway URL. The developer also needs Claude Code v2.1.275 or later. In that case `/logout` sends the stored tokens to the endpoint in addition to deleting the local credential. The gateway server shipped in the `claude` binary advertises no such endpoint.

**What if the revocation endpoint is down during sign-out?**
The developer is still signed out locally. The revocation request is best effort, and `/logout` completes with or without a reply.